A Claude IP allowlist, if your organization has one, applies to the connect tokens and setup tokens of MCP tunnels in Claude Enterprise. An Owner or Primary Owner adds the egress address of each cluster, host, or forward proxy. When an address is missing, setup fails with 403, or the tunnel client logs `HTTP 403 Forbidden`.